**Q: I've tuned my personal Claude settings carefully over time. I also have an account in our Claude Enterprise organization. When I choose "Bring what you can" under the domain claim, my personal preferences override the org's where they differ, right?**

It works the other way around. When a user with both a personal Claude account and an existing Claude Enterprise account chooses "Bring what you can" during a domain claim, and the personal and organization settings conflict, the organization's settings apply. A domain claim is the process in which an admin claims the company email domain and personal accounts on it close. Whatever data can move is added to the organization's workspace, and the move can't be undone afterward.